**Running a refused `rm` yourself after Claude Code blocks it**

Sometimes a deletion is truly needed, yet Claude Code declined to execute it, whether in the terminal, the VS Code extension's chat panel, the Desktop app, a `-p` run, or an Agent SDK session. You can review the full command and execute it yourself from your shell. This option is open in every place where Claude Code denies a critical-path removal, its term for a dangerous `rm` such as one targeting `~` or `/mnt`.